Turning on automatic, token-triggered summarization in a Claude Messages API request takes two similar-looking strings, each with its own place. One goes inside `context_management.edits` as the edit type and reads `compact_20260112`. The other is sent as a beta header, because threshold compaction is in beta, and its spelling uses hyphens where the edit type does not: `compact-2026-01-12`.